**Q: Base URL and headers for calling Claude Managed Agents with curl?**

A: The base URL is `https://api.anthropic.com/v1`. Requests carry four headers: `x-api-key` with your key, `anthropic-version: 2023-06-01`, the beta header `anthropic-beta: managed-agents-2026-04-01`, and `content-type: application/json`. You create the key at platform.claude.com under API keys. Anthropic's launch-your-agent skill loads the key from a `.env` file and keeps the headers in a bash array named `H`, which each later curl call expands as `"${H[@]}"`. It runs this setup in every terminal:

```bash
set -a; source .env; set +a
BASE=https://api.anthropic.com/v1
H=(-H "x-api-key: $ANTHROPIC_API_KEY" -H "anthropic-version: 2023-06-01" \
   -H "anthropic-beta: managed-agents-2026-04-01" -H "content-type: application/json")
```